A consultant named Ingrid has been hired to review how a furniture maker's help desk is set up. She needs inventories of teams, queues, customer ratings and similar items, and she asks whether these can be pulled while working in Claude.

The client uses Zendesk, so she checks Zendesk MCP Bridge, a Claude marketplace plugin that brings live Zendesk Support workflows into Claude. Besides `C_zendesk-public-api_list_chats`, it names eight listing tools under the prefix `C_zendesk-public-api_`:

```
C_zendesk-public-api_list_groups
C_zendesk-public-api_list_macros
C_zendesk-public-api_list_organizations
C_zendesk-public-api_list_queues
C_zendesk-public-api_list_requests
C_zendesk-public-api_list_satisfaction_ratings
C_zendesk-public-api_list_search_results
C_zendesk-public-api_list_slapolicies
```

By name, they cover groups, macros, organizations, queues, requests, satisfaction ratings, search results and SLA policies. Two conditions apply to Ingrid's review. The plugin works through the user's existing Zendesk account and permissions, and using it requires enrollment in the Zendesk Bridge Open EAP from Zendesk Admin Center > AI > External AI.